Finding out the origin and cause of an interrupt in a TypeScript Agent SDK application takes a callback on the `Interrupt` hook event, on Agent SDK v0.3.335 or later. Three origins are possible (`"user"`, `"session"`, `"system"`) and four causes (`"stop"`, `"permission_denied"`, `"rewind"`, `"other"`), found in `source` and `reason` respectively. The `via` field, when present, holds `"terminal"` or `"client"`. The input type is named `InterruptHookInput`.

```typescript
function logInterrupt(input: HookInput) {
  if (input.hook_event_name !== "Interrupt") return;
  if (input.reason === "permission_denied") {
    console.log(input.source, input.via);
  }
}
```